Two complaints reach the developer of a theater box-office agent after its move to Claude Opus 5. Finance says exchanges cost more to handle, and the ushers say some answers are wrong. The developer assumes one bug explains both.

Stale prompt text actually does two kinds of damage on a newer Claude model. Instructions that the model follows too literally, such as "verify twice," cost money. Text that no longer fits the model costs accuracy. In Anthropic's support-desk evaluation, three items of the second kind each restored accuracy on Claude Opus 5 when removed: a retired thinking setting, contradictory rules, and a hand-rolled scratchpad that conflicted with the model's own thinking.

Running `/claude-api prompt-audit` in Claude Code covers both complaints, because this Claude API skill command reads prompts and request code alike and reports what was written for a different model.